**MCP tool call timed out with the server's question unanswered (Claude Code)**

```text
MCP server "<name>" tool "<tool>" timed out after <N>s. The server asked the user a question, and no answer came before the time limit. Do not call this tool again in this turn. Tell the user that the server's question got no answer, and wait for their reply.
```

Claude Code gives this result in non-interactive mode. An MCP server asked for input through elicitation during a tool call, and the call's time limit ran out before an answer came. Before v2.1.310, the result ended at `timed out after <N>s` and said nothing about the question.